# Pull request description: stop changing the active profile in our model-listing helper

**Problem.** Our bash helper switched the `ant` CLI's active profile in order to list models in a second workspace:

```bash
ant profile activate other-ws
ant models list
```

`ant profile activate` makes a lasting change. Everyone who ran the helper had to remember `ant profile activate default` afterwards.

**Change.** The helper now names the profile for a single command, so later commands stay on `default`:

```bash
ant --profile other-ws models list
```

**Why not the variable form?** `ANTHROPIC_PROFILE=other-ws ant models list` also lasts for one command. We picked the flag because some of us export an API key. The points below describe the latest version of `ant` and hold only when no key or token is piped to the command, which the helper never does.

- With `--profile`, requests disregard `ANTHROPIC_API_KEY` and `ANTHROPIC_AUTH_TOKEN`. Any `Authorization` or `X-Api-Key` line in `ANTHROPIC_CUSTOM_HEADERS` is removed from the request too.
- `ANTHROPIC_BASE_URL` stops counting. The host is the `--base-url` value if one is passed, otherwise the profile's `base_url`, and otherwise `https://api.anthropic.com`.
- A misspelled or missing profile fails the request. Under `ANTHROPIC_PROFILE`, a missing profile fails only when both credential variables are unset, so a typo could go through on someone's exported key.
- A signed-out `other-ws` fails too, if it holds no federation settings.

**For reviewers.** Anyone who relies on `ANTHROPIC_BASE_URL` to reach a different API host needs to pass `--base-url` or have that host in the profile's `base_url`. Anyone without an `other-ws` profile needs to sign in under that name before using the helper.